**Q: One bad week on ads. What's Claude supposed to say under the ad-manager skill?**

The ad-manager skill in Anthropic's Small Business plugin models a reply that puts the week in context and holds off. Its illustrative good response reads:

```
Cost per lead was USD 89 this week against a USD 54 average — but that's 6 leads on
a rainy week, which is inside normal swing for this account. Nothing to do
yet. If it stays above USD 70 for three straight weeks, that's real and we act.
```

Before the last sentence, four things happen. The week is measured against the account's average, the small lead count and the circumstances (6 leads, rainy weather) are noted, the spike is called normal swing for this account, and no action is taken yet. The numbers are sample figures.